The first planning workbook Claude built for Hannah's career-change bootcamp was usable, but the budget had too many overlapping lines and the diagram linking activities to results was dense with text. She started fixing cells by hand.

A program toolkit from Claude improves through rounds of specific feedback, so the first draft shouldn't be treated as final. After reviewing the Excel file, Hannah can name the element and the change she wants. "Make the logic model more visual with icons" addresses the dense diagram, since the logic model is the sheet mapping inputs to outcomes. "Tighten the resource budget categories" handles the budget. "Create dropdown filters on the evaluation framework" refines the measurement sheet. Each round of feedback produces increasingly sophisticated results, and Hannah can keep going in the same Claude conversation toward a portfolio-quality workbook.